**Legacy ZDR org. Convert current workspace to EFS, or start fresh?**

Start fresh. When your organization has a Legacy Zero Data Retention (ZDR) arrangement, Enterprise Frontier Safeguards (EFS, in beta) belongs in a newly created workspace. On Claude Models on Google Cloud (Anthropic managed), pick the **Enterprise Frontier Safeguards** card during workspace creation in the Claude Console. An existing workspace that is set to **Legacy ZDR** won't let you select that card. The Default Workspace isn't an option for EFS in any case.

One exception goes further: a company holding both a Business Associate Agreement (BAA) with Anthropic and Legacy ZDR should use EFS in a new organization.